**Comparing the reporting tools and APIs in Claude Enterprise**

Anthropic's webinar "Controlling Cost and Maximizing Value: Guidance for Enterprise Admins" separates the tools that track and report spend in Claude Enterprise from the tools that control it. Six items fall under tracking and reporting. Three APIs appear across the two categories, and each has its own job.

| Tool | Category | Role in the webinar |
|---|---|---|
| Analytics dashboard | Track and report | Viewing analytics |
| Analytics Chat | Track and report | Natural language answers about cost |
| Member spend visibility | Track and report | Lets members see their own spend |
| Spend report CSV export | Track and report | The spend report as a CSV file |
| Analytics API | Track and report | Usage and cost data |
| Compliance API | Track and report | Audit logs |
| Admin API | Control | Setting member limits at scale |

The main distinction among the APIs is between reporting and setting. Usage and cost data come from the Analytics API, while audit logs come from the Compliance API. The Admin API belongs to the other category: it is the one used to set spend limits for members when that has to be done at scale.

Among the tools that are not APIs, the difference lies in format and audience. An admin who wants a cost answer in natural language uses Analytics Chat, and one who wants a file uses the spend report CSV export. Member spend visibility is aimed at the individual members, who can see what they themselves have spent.